**Q: Claude Code ignores keys it doesn't recognize in `marketplace.json`, right? So if I give a plugin a source type it doesn't support, I should only see a warning?**

No, that one is an error. The leniency you're thinking of covers unknown top-level keys and unknown plugin-entry keys: Claude Code ignores them when loading, and `claude plugin validate` lists each as a warning.

The type of an entry's `source`, which tells Claude Code where to fetch the plugin, is treated strictly. If it isn't one of the supported plugin source types, validation fails with `Invalid input` on that entry's `source`. Change the type to a supported one, such as `github`, `npm` or `archive`, and include the fields that type requires.